**Telling a code execution error from a normal result (Go)** *`BashCodeExecutionToolResultBlock`: which field do I look at first?*

Start with `b.Content.Type`. In the Anthropic Go SDK, the `Content` field of a `BashCodeExecutionToolResultBlock` is a union, meaning one value that can hold different variants, and `Type` says which variant arrived. Branch on it before touching any other field. When it equals `bash_code_execution_result`, read `Stdout` and `ReturnCode`; otherwise read `ErrorCode`. This block is what the non-beta code execution tool `CodeExecutionTool20260521Param` returns on `client.Messages.New`.

```go
case anthropic.BashCodeExecutionToolResultBlock:
    if b.Content.Type == "bash_code_execution_result" {
        fmt.Println("stdout:", b.Content.Stdout, "exit:", b.Content.ReturnCode)
    } else {
        fmt.Println("error:", b.Content.ErrorCode)
    }
```